**How to use a Cardputer-Adv after m5-onboard finishes**

The m5-onboard skill, part of the cwc-makers plugin in Anthropic's claude-plugins-official repository, flashes UIFlow 2.0 firmware onto an M5Stack device and installs the Claude Buddy app bundle. When `m5-onboard go` reaches its `DONE` banner, the skill says the Cardputer-Adv is ready to use on its own. These steps cover the first session.

1. **Switch it on.** Slide the switch on the right edge of the Cardputer-Adv. The same switch turns it off. Unplugged, the board runs from its internal LiPo battery, and USB-C charges it.
2. **Watch the boot.** A short boot log scrolls past. The bundle's `main.py` then tries to join a hard-coded event WiFi network with the SSID `cardputer` and shows the result on the LCD. It makes this attempt on every boot. A failure does not block anything, because the connect is best-effort and the launcher always continues.
3. **Pick an app.** The launcher menu appears automatically and lists every `.py` file in `/flash/apps/` along with the top-level `/flash/*.py` entries. Scroll with the arrow keys or the keyboard's trackpoint-style cursor keys, press Enter to launch the highlighted app, and press ESC inside an app to return to the launcher.
4. **Pair Claude Buddy with Claude Desktop.** The app talks to the desktop over BLE (Bluetooth Low Energy). The first time, open Help → Troubleshooting → Enable Developer Tools in Claude Desktop; this is needed once and persists across launches. Then choose Developer menu → Hardware Buddy → Connect.

The pairing in step 4 does not depend on the WiFi result in step 2. The link to Claude.app is local, so BLE works whether or not the device joined the event network.